**A mid-turn message whose result never comes**

Waiting indefinitely for a result that names a message sent during a running turn is risky in a TypeScript Agent SDK application. Claude Code may have discarded the message: Claude never sees it, no later turn picks it up, no result is produced for it, and no `user_message_uuids` list ever contains its `uuid`. Put a timeout on that wait whenever hooks are able to block. The cause is a `UserPromptSubmit` hook blocking the message at pickup with output that is only a block; adding `continue: false` leads to a stop instead.